**`output_config.effort` takes over from `budget_tokens`**

`output_config.effort` is the Messages API field that sets thinking depth once a request uses adaptive thinking. Migrating from extended thinking takes three edits: delete `budget_tokens`, change `thinking.type` from `"enabled"` to `"adaptive"`, and add the effort. In the Python SDK, a Claude Sonnet 4.6 call that used to pass `thinking={"type": "enabled", "budget_tokens": 10000}` ends up like this:

```python
client = anthropic.Anthropic()

response = client.messages.create(
    model="claude-sonnet-4-6",
    max_tokens=16000,
    thinking={"type": "adaptive"},
    output_config={"effort": "high"},
    messages=[{"role": "user", "content": "Is 221 a prime number?"}],
)
```

The effort value sits in `output_config`, a separate argument from `thinking`.